To save space, a music-library agent on Claude Fable 5.2 picks the few tools that seem relevant to each message and sends only those in `tools`. Its playlist tool's description also includes a live count of the user's playlists.

Both habits conflict with preserved thinking, which Claude Fable 5.2 supports. In a Claude API request, `tools` comes before all of the thinking in the conversation. Adding, changing, or removing a tool there makes that thinking invalid, and the request can fail the prefix check with a 400 error. The change can be tiny: one reworded sentence in a description is enough. A deferred tool is the exception to this rule.

The agent should send the same `tools` on every request, with fixed descriptions. The playlist count can move to a text block in the newest user message, stated only when it changes.